**A shared dependency that auto-update leaves in place**

When two installed Claude Code plugins rely on the same dependency and their version ranges have no version in common, as with `~2.1` and `~3.0`, auto-update makes no change, and the dependency keeps its current version. To see which plugin's constraint is involved, a user opens `/plugin` and goes to the **Errors** tab, where an entry gives the name of the constraining plugin.